Instead of clicking through an nCino mortgage pipeline, a loan officer can ask Claude in conversation to search and triage loans or to check a loan's status and detail. The same conversation can be used to reassign loans, update borrowers and check verification status. These abilities are the ones described in the Claude marketplace listing for the plugin called nCino Mortgage LO MCP.